Grant money funds a birdwatching app's field-note summarizer, and the grant form asks for the worst-case monthly bill from the Claude API. The developer has been guessing from last month's invoice.

The usage tier sets that ceiling. Each of the Start, Build and Scale tiers carries a monthly spend cap, the maximum that an organization can spend on the API in a calendar month. For the two lower caps:

| Usage tier | Monthly spend cap |
| --- | --- |
| Start | $500 USD |
| Build | $1,000 USD |

On Start the form's answer is $500 USD, and on Build it is $1,000 USD. The developer can confirm the organization's cap under Spend limits in the Claude Console (`platform.claude.com/spending/spend-limits`). The same place lets the organization set its own limit, which cannot exceed the current tier's cap.